Helping users understand their credit health is the stated purpose of one plugin in the Claude marketplace, whose listing carries the tagline "Credit score factors & insights." That plugin is Intuit Credit Karma. It can be added to Claude, and its listing page is found at claude.com/marketplace/plugins/intuit-credit-karma.